**Order of work in a hands-on Claude Managed Agents session**

One of the Code with Claude sessions listed on claude.com is devoted to building with Claude Managed Agents. Its description is written as a promise of what attendees will do, and it divides the work into two stages joined by the word "then".

1. **Deploy.** The first stage takes a participant from nothing to a deployed agent. The build starts "from scratch", and the session's listing describes the agent that comes out of it as production-ready.
2. **Debug and monitor.** The second stage concerns that same agent after deployment. Participants work in the developer console, where they debug the agent and monitor it live.

The order means that the console work is done on an agent that the participant has just deployed in the first stage. Three activities are covered in total: deployment, debugging and monitoring. The developer console is named in connection with the last two of them.

The listing labels the format a "hands-on build session", and it can be found at https://claude.com/code-with-claude/session/tyo-build-production-ready-agent.